# The Linear connector in Claude Tag

Claude Tag can be connected to Linear, the issue tracking service. Once an admin adds the Linear connector, Claude is able to file tickets and post status updates from a thread. This works in any channel where the connector is on.

**Whose access it uses.** Claude signs in to Linear with a credential of its own. It does not borrow the credential of the person who asked for the ticket, or of any other person.

**What kind of integration it is.** The word "connector" covers several things, so the type matters. The Claude Tag Linear connector makes calls to Linear's HTTP API. It is not an MCP server. It is also distinct from a personal claude.ai connector that an individual member has.

**How Claude learns the API.** The connector supplies access, and a companion piece supplies the know-how. Anthropic's plugin marketplace has a Linear plugin, and the connector should be paired with it so that Claude knows how to call the Linear API.

**Where the secret is applied.** A component called the Agent Proxy adds the Linear credential to Claude's traffic. The injection happens at the network boundary, outside the sandbox.

Taken together, a request in a thread to open a Linear ticket becomes an HTTP API call that Claude makes under its own credential, which the Agent Proxy attaches at the network boundary.